"We moved to the cloud and the crashes stopped, so why do we still ship so little?" An engineering manager at a fast-growing lender asks this, and Capitec's history shows the same gap. According to Anthropic's customer case study, the South African bank had built its systems to serve perhaps five or ten million clients comfortably, and they came to carry 26 million. "We were at the edge of what the systems would yield," said Andrew Baker, Group CIO at Capitec. Rebuilding on Amazon Web Services (AWS) ended the run of month-end outages, but support still consumed most of the engineering team's time. Baker said, "Seventy percent of our time was audits, support, uptime, what happened to this. And then we would try and do a day a week worth of product development."